# Code review: a worker step for an environment's work queue

The submitted function uses `client.beta.environments.work`, the beta namespace in the Anthropic Python SDK for an environment's work queue. `get_work_id` is the author's own helper, which returns a work item's ID.

```python
def step(client, environment_id):
    work = client.beta.environments.work.poll(environment_id)
    work_id = get_work_id(work)
    client.beta.environments.work.ack(environment_id, work_id)
    work = client.beta.environments.work.heartbeat(
        work_id, environment_id=environment_id
    )
```

**Handle `None`.** `poll` performs GET `/v1/environments/{environment_id}/work/poll` and is typed `Optional[BetaSelfHostedWork]`. The helper is called without checking for an empty result.

**Fix the `ack` call.** Its signature is `ack(work_id, *, environment_id)`, so the work ID leads and the environment ID is a keyword. The call posts to `/v1/environments/{environment_id}/work/{work_id}/ack` and returns `BetaSelfHostedWork`.

**Don't overwrite `work`.** `heartbeat` posts to `.../work/{work_id}/heartbeat` and returns `BetaSelfHostedWorkHeartbeatResponse`, which is a different type. `stop`, which posts to `.../work/{work_id}/stop`, does return `BetaSelfHostedWork`, as do `retrieve` (GET) and `update` (POST) on `/v1/environments/{environment_id}/work/{work_id}`.

```python
def step(client, environment_id):
    work = client.beta.environments.work.poll(environment_id)
    if work is None:
        return
    work_id = get_work_id(work)
    work = client.beta.environments.work.ack(
        work_id, environment_id=environment_id
    )
    beat = client.beta.environments.work.heartbeat(
        work_id, environment_id=environment_id
    )
```

**For the planned monitoring view,** two more of the namespace's eight methods apply. `stats(environment_id)` calls GET `.../work/stats` and returns `BetaSelfHostedWorkQueueStats`. `list(environment_id, **params)` returns `SyncPageCursor[BetaSelfHostedWork]`. If the view also shows Managed Agents sessions, annotate those separately, because `client.beta.sessions.list()` returns `SyncBidirectionalPageCursor[BetaManagedAgentsSession]`.